To produce a results file for the summarization tests in Anthropic's claude-cookbooks repository, a user works from inside the guide's `evaluation` directory with credentials already set. That means `export ANTHROPIC_API_KEY=YOUR_API_KEY`, or whichever other keys the chosen providers require. The output lands in `../data/results.csv` and can be inspected afterwards with `npx promptfoo@latest view`. The Promptfoo command that generates it is:

```
npx promptfoo@latest eval -c promptfooconfig.yaml --output ../data/results.csv
```